"Be clear but concise" is Anthropic's guideline for trimming Claude API prompts to lower latency, the time taken to process a prompt and respond. It calls for conveying intent plainly and leaving out unnecessary details and redundant information. The guideline carries a caution: Claude lacks context on the developer's use case, so it might not make the intended inferences if the instructions are unclear.